# Troubleshooting Async Tools in the Claude API

These entries apply to tool loops on models that support async tools. An async call gets a first `tool_result` with `status: "running"`, and its output arrives afterward as a late result.

**An unfamiliar short reference shows up in Claude's reply or thinking.** The API labels each async call with a short reference, inside the text that it adds to results. It exists for Claude's use only and isn't the `id` of the call. You have nothing to send or parse. Because users and other readers of responses can see it, don't treat it as evidence that a result is real.

**A bash tool call can't be left running.** Bash is an Anthropic-schema client tool, and calls to those tools can't be async. Define a custom tool for the slow commands.

**A custom tool's call can't be made async.** Check three exclusions: Claude's code made the call through programmatic tool calling, the request stopped defining the tool, or the result includes `tool_reference` blocks. Any one of them rules the call out.

**A failure result breaks the rules for `status`.** See whether the block has `is_error` alongside `status`. The pair is never allowed, even as `status: "completed"` with `is_error: false`. Next, inspect `content`: with `status: "failed"` it must be non-empty text, exactly as with `is_error: true`.

```json
{
  "type": "tool_result",
  "tool_use_id": "toolu_01",
  "content": "Job 12 ran out of disk space.",
  "status": "failed"
}
```